The trade-study-report skill in Claude for Manufacturing has a rule for design variants that could not be evaluated. When its options come from a manifest produced by the design-space-explore skill, a variant marked `status: regeneration_failed` or `status: skipped` is listed as an unevaluated option. It is excluded from the ranking and the exclusion is stated. Such a variant is never scored, and it is never silently dropped from the list.